Marisa runs a bakery and wants a dozen posts for next month. She has been burned before by a freelancer who designed everything before asking which dates suited her, and she is traveling for a week in the middle of the month.

The social-content-engine skill in Anthropic's small-business plugin (GitHub repository anthropics/knowledge-work-plugins) has a step for this called Checkpoint 1, the calendar approval. Its gotchas file tells Claude to show the calendar table first and wait for an explicit "looks good" from the owner before opening a single Canva API call. The failure it describes is taking the brief, calling `POST /autofills` for all 12 posts at once, and showing designs before the schedule is agreed. Marisa reviews the table, removes her travel week, and gives her approval. Design generation in Canva begins only after that.